Claude Opus 4.7 can still be called, but it is no longer the current Opus model. Its lifecycle record on Claude Platform reads as follows:

| Field | Value |
| :-- | :-- |
| Status | Active (legacy) |
| Released | April 16, 2026 |
| Retirement | Not sooner than April 16, 2027 |

The retirement entry is an earliest possible date. Developers who use the model should consider migrating to Claude Opus 5.6, which is the current Opus model.